Reclaim.ai offers Claude a group of tools named for scheduling and lookup. On the scheduling side, its Claude marketplace listing shows `find_open_time`, `suggested_times`, `get_schedule` and `focus_stats`. For looking up information, it shows `get_user_preferences`, `get_org_relationships`, `search_contacts` and `get_zoom_meeting_summary`. These eight sit in the same tool list as Reclaim.ai's event and task tools.